When a portfolio manager opens a broker note, she wants to know within seconds which stock it covers, whether the analyst changed the call, and whether the target moved.

The earnings update template in the earnings-analysis skill (earnings-reviewer plugin, Anthropic's anthropics/financial-services repository) puts all of that in the page 1 header:

```
[COMPANY NAME] ([TICKER])
[QUARTER] [YEAR] EARNINGS UPDATE

[Current Date]

Rating: [MAINTAIN/RAISE/LOWER] [RATING]
Price (as of [date]): $XX.XX
Price Target: [OLD → NEW if changed, or MAINTAIN $XXX]
```

The header names the company and ticker, the quarter and year, and the current date. The rating line pairs an action (maintain, raise or lower) with the rating itself. The share price carries its own "as of" date. A changed price target appears as old → new, and an unchanged one is shown as maintained.